A thinking block's signature is the final part to arrive when the Claude API streams the block with `display` set to `"summarized"`. It matters for the next turn. To continue the conversation after streaming a thinking summary, a developer builds the final message with the SDK's helper, and the helper keeps the signature. A loop that only prints `thinking_delta` and `text_delta` content displays the summary and answer, and the helper handles the message assembly.